**Can Claude do anything with a photo of my grandmother's handwritten recipe, or does it only work with typed text?**

Claude works with images as well as typed text. Its vision capabilities let it analyze and understand photos, screenshots, diagrams and handwritten notes, so a picture of your grandmother's recipe card is a usable starting point.

Once you upload the image, Claude can extract the handwritten text, add helpful context about the ingredients or techniques in the recipe, and create a digital recipe card that you can cook from and share with relatives. A request as short as "Read this recipe and turn it into something I can share with family" gets the process started.